**If I go with programmatic access for a Claude Platform MCP tunnel, federation replaces the token and certificate, yes?**

It doesn't replace them. Programmatic access changes how credentials reach the tunnel stack (the proxy and cloudflared containers), and the stack still needs the same two at runtime in either mode. The tunnel token authenticates cloudflared's outbound connection. The server certificate is what the proxy presents during inner TLS, the handshake between it and Anthropic's back end, and it has to be signed by a CA registered on the tunnel. With programmatic access, a setup component uses Workload Identity Federation to fetch the token, generate the CA and certificate, and register the CA. In manual mode you do those jobs. MCP tunnels on Claude Platform are in research preview.